**Claude for Microsoft 365 and the BAA**

Claude for Microsoft 365 is available to use in Claude Enterprise. Some of its features are in beta and are not covered under Anthropic's Business Associate Agreement (BAA). Administrators who enable Claude for Microsoft 365 are responsible for ensuring that their workforce uses it in compliance with applicable legal obligations.